Dimitri retired from a career in wealth management and has never commented on a software project before. He wants to join a conversation in Anthropic's GitHub repository anthropics/claude-for-financial-advisors, which holds a plugin of ready-to-run Claude Cowork workflows for financial advisors, but he wonders whether a 68-year-old beginner belongs there.

The repository's Code of Conduct addresses this in its opening commitment. The project says it is committed to providing "a welcoming and respectful environment for everyone who participates in this project." That commitment holds regardless of age, body size, disability, ethnicity, gender identity and expression, level of experience, nationality, personal appearance, race, religion, or sexual identity and orientation. Two of those items, age and level of experience, are the ones Dimitri was worried about. He should also know that the README describes the project as not actively maintained or monitored, so issues may not receive a response.